Three bug fixes went into Hana's Terraform helper plugin this month, all pushed to the GitHub repository that her Claude Code marketplace entry points at. Her infrastructure colleagues keep reporting the same bugs, even after updating.

The cause is a line in her `plugin.json` that hasn't changed since launch:

```json
"version": "1.0.0"
```

Claude Code keeps users on their cached copy of a plugin until the version string changes. Commits pushed under an unchanged `"version": "1.0.0"` don't reach them.

Hana has two valid approaches. She can increase `version` on every release, starting now with a value such as `1.0.1`. Alternatively, she can omit `version` from both `plugin.json` and the marketplace entry, and users then track her commits. This choice applies to every install except two kinds: a plugin loaded in place from a marketplace added from a local path, and a plugin installed from a `command` source.